To avoid mixing, a conference agenda builder stores a separate history for each model and copies only plain text between them. Chats start on Claude Fable 5.1, go to an older model such as Claude Opus 5 for a turn, and then return.

One shared history works better on the Claude API. If the client keeps it intact, the round trip loses nothing. Back on Claude Fable 5.1, every `thinking` block (saved reasoning) is read again: those from before the switch, the older model's own block, and those produced after the return. This was observed through four turns. A Claude Fable 5.1 block produced after the older model's turn is valid, and the chain of Claude Fable 5.1 blocks is unaffected by another model's turn in between.

Sending that same four-turn history to the older model drops exactly the Claude Fable 5.1 blocks, for that request, and keeps the older model's own.